**Worked example: running one query in the LlamaIndex multi-document agents notebook**

The Claude Cookbook tutorial "Multi-document agents" (published March 2, 2024) is a Python notebook that uses LlamaIndex to build retrieval-augmented generation (RAG) over the Wikipedia pages of Toronto, Seattle, Chicago, Boston and Houston. Each city document gets its own ReAct agent, an agent that works in Thought, Action and Observation steps. The LLM is Claude Opus 5.5, configured as `Anthropic(model="claude-opus-5-5")` from `llama_index.llms.anthropic`.

Here `query_engine` is the notebook's query engine over the city agents. One cell asks about Houston:

```python
response = query_engine.query("Who and when was Houston founded?")
```

The recorded output opens with `Retrieval entering Houston: ReActAgent` and then shows the agent choosing `vector_tool`. Because the notebook sets its root logger to INFO, the following line is interleaved with the agent's steps, four times for this one question:

```
HTTP Request: POST https://api.anthropic.com/v1/messages "HTTP/1.1 200 OK"
```

Each such line records a LlamaIndex request to Claude, and the URL shows that the requests go to Anthropic's `/v1/messages` endpoint.

The call returns an object, and the final answer text is held in its `.response` attribute. Since the variable is also named `response`, the expression reads `response.response`. The notebook places that text in an HTML paragraph with a 20-pixel font:

```python
from IPython.display import HTML, display

display(HTML(f'<p style="font-size:20px">{response.response}</p>'))
```

Both `HTML` and `display` come from `IPython.display`. The summary questions about Boston's sports teams and Chicago's positive aspects follow the same two steps: call `query_engine.query(...)`, then render `response.response`.